A podcast producer joins other people's Zoom calls as a guest, using a Windows app that asks the host for permission to record. She wants the app to tell her whether the host said yes, said no, or never answered. In the Zoom Meeting SDK, the request is made with `RequestLocalRecordingPrivilege()`, and its result is delivered to the listener callback `onLocalRecordingPrivilegeRequestStatus(RequestLocalRecordingStatus status)`. The partner-built Zoom plugin (anthropics/knowledge-work-plugins) handles values including `LocalRecordingRequestStatus_Granted`, `LocalRecordingRequestStatus_Denied` and `LocalRecordingRequestStatus_Timeout`, with a `default` branch that prints any other status. One branch of its `switch (status)` reads:

```cpp
case LocalRecordingRequestStatus_Timeout:
    std::cout << "Recording privilege request: TIMEOUT" << std::endl;
    break;
```

Those three values let her app show a different message for approval, refusal and timeout.